`ThinkingConfigDisabled` and a thinking budget are both invalid for Claude Opus 5.6, Claude Sonnet 5.6 and Claude Opus 5.5 in the Anthropic C# SDK. The first tries to switch thinking off, and the second (`new ThinkingConfigEnabled { BudgetTokens = N }`) tries to fix a token amount for it. The Claude API answers either one with a 400, and no effort level makes the disabled setting acceptable. Thinking is always on for these three models, so its depth is controlled through `OutputConfig.Effort`, whose default here is `medium`.